**What does the Excel demo agent's setup consist of?**

*Excel demo agent in claude-agent-sdk-demos: what's in the environment? Just Python?*

Python is one of three pieces. The setup for the Excel agent in `excel-demo/agent` of anthropics/claude-agent-sdk-demos includes Python 3.13.5, LibreOffice, and a Python virtual environment containing the required packages. LibreOffice is there for formula recalculation, which the agent's xlsx skill performs through its `recalc.py` script. The virtual environment sits in the `.venv` directory of the agent folder and carries `openpyxl` and `pandas`.